Between 2026-05-29 and 2026-06-02, four product surfaces came under connector call classification in the Claude API's beta Get Connector Usage endpoint (`GET /v1/organizations/analytics/connectors`; Claude Enterprise plan, `read:analytics` scope). Claude in Office was first on 2026-05-29, Claude Code followed on 2026-05-30, claude.ai on 2026-06-01, and Cowork was last on 2026-06-02. Coverage runs forward only from each surface's date. Cowork clients older than annotation forwarding have their calls placed in `unclassified_call_count` instead of the other two buckets, `read_call_count` and `write_call_count`.